**Q: My monitoring uses "up" and "down" for services. Is that what `services.json` expects in the Agent SDK workshop's freeform breakout?**

Not quite. The `status` field has three values: `healthy`, `degraded` or `down`. The file belongs to the `ops` tool category in the freeform breakout of Anthropic's Agent SDK workshop (anthropics/agent-sdk-workshop), sits in `02-breakouts/freeform/data`, and has this shape:

```json
[{"name": "...", "status": "healthy|degraded|down", "dependencies": ["..."], "current_alerts": ["..."], "last_deploy": "..."}]
```

The pipes list alternatives, so pick a single value for each service, such as `"status": "degraded"`. Both `dependencies` and `current_alerts` are arrays of strings, while `name` and `last_deploy` are plain strings. The `ops` category also uses `alerts.json` and `runbooks.json`.